# The Project Tag Keys Endpoints in the Claude API

An organization has named tag keys, and a project can hold a value for a key. Some keys keep a list of values. The beta organization endpoints of the Claude API include four operations for project tag keys, two that read keys and two that work with a key's list of values.

```
GET  /v1/organizations/apps/project_tag_keys
GET  /v1/organizations/apps/project_tag_keys/{project_tag_key_id}
GET  /v1/organizations/apps/project_tag_keys/{project_tag_key_id}/values
POST /v1/organizations/apps/project_tag_keys/{project_tag_key_id}/values
```

## Reading keys

The first operation, List Project Tag Keys, returns the organization's tag keys with the newest first. The second, Get Project Tag Key, takes a `project_tag_key_id` in the path and retrieves that one key. Archiving does not put a key out of this operation's reach, since it retrieves a key whether it is archived or not.

## Working with values

The remaining two operations share the `/values` path and differ by HTTP method. List Project Tag Values, the `GET` form, returns the values on the key's list ordered by their lower-case form. The two listing operations therefore sort differently: keys come back by recency, and values come back by their lower-cased text.

Add Project Tag Value, the `POST` form, puts a value on the key's list. Sending a value that the list already contains returns that value unchanged. This holds for archived values too, which stay archived after the request. A caller that needs an active value should check `archived_at` in the response instead of treating a returned value as proof that it is active.